A district curriculum coordinator is reviewing the skills that come with Claude for Teachers. She wants to read exactly what guidance governs the tiering of a history or civics lesson, and she needs to know where that guidance is written down.

It is in Anthropic's GitHub repository anthropics/k12-teacher-skills, at this path:

```
plugin/skills/k12-lesson-differentiation/references/social_studies.md
```

The file is titled "Social Studies — differentiation pedagogy." The `k12-lesson-differentiation` skill, which adapts an existing lesson into below, at and above proficiency-level versions, loads it when the subject is social studies. Inside, she will find instructions for identifying the lesson to be adapted, for grounding it in standards, and for applying eight differentiation rules to every differentiated lesson.